A client service lead is helping an advisor get ready for a review and wants to know whether a fund company's published views on a few subjects can be brought into the preparation without someone reading through its library.

Within Claude for Financial Advisors, a plugin for Claude Cowork, `research-read` handles that search. It searches one connected research platform, meaning an asset manager's published research, for example Capital Group. The topics are handed to it by a skill, one of the plugin's ready-to-run workflows. For each topic, it returns the findings as finished entries. The platform has to be connected, as the plugin reaches a firm's tools through third-party connectors. The advisor weighs the findings and makes any recommendation.